An aquarium-care app writes short tips with `claude-haiku-5-5` and long tank-setup guides with `claude-opus-4-8`. Its developer wants cut-off guides to continue, and asks whether that forces a change of model now or after an upgrade.

Resumable Messages, in beta with the header `resumption-2026-10-08`, supports both of those models. The full list by family is:

| Family | Model IDs |
| --- | --- |
| Haiku | `claude-haiku-5-5` |
| Sonnet | `claude-sonnet-5`, `claude-sonnet-5-5`, `claude-sonnet-5-6` |
| Opus | `claude-opus-4-8`, `claude-opus-5`, `claude-opus-5-5`, `claude-opus-5-6` |
| Fable | `claude-fable-5`, `claude-fable-5-1`, `claude-fable-5-2` |
| Mythos | `claude-mythos-5`, `claude-mythos-5-1`, `claude-mythos-5-2` |

The app can keep its current pair. Moving the guides to `claude-opus-5-6` or `claude-sonnet-5-6` would also stay within the list, and any other candidate should be matched against these exact IDs.